User profiles give Anthropic a way to attribute Claude traffic. Each one is an API record, and it sets the requests of a single customer or application apart from the platform's own requests and from those of the platform's other customers. When you offer Enterprise Frontier Safeguards (EFS) to customers, which is in beta, requests to a workspace with EFS on carry a user profile ID. That holds in both custody arrangements: when you hold the key and bucket, and when the customer does.